`CLAUDE_CODE_MCP_STARTUP_WAIT_MS` is an environment variable that Claude Code gained in version 2.1.274 (September 17, 2026). It bounds how long the first turn of a non-interactive session waits for MCP (Model Context Protocol) servers that are still connecting, and `0` means no wait:

```
CLAUDE_CODE_MCP_STARTUP_WAIT_MS=0
```

A related startup improvement shipped in that version. Sessions run with `--input-format stream-json` stopped holding the first turn for up to 2s on behalf of connecting MCP servers whose tools are deferred by tool search. Those tools arrive on a later turn.